Three kinds of traffic can arrive under one organization on the Claude API: the organization's own usage, the requests of a given end customer (a customer using Claude through the organization's product or platform), and the requests of every other end customer. If Anthropic can tell these apart, a restriction or a ban can be limited to the one customer's profile, not placed on the entire organization. User profiles are the feature that provides this separation.